The `effort` parameter controls thinking depth on Claude Haiku 5.5. This model uses adaptive thinking, a mode in which it decides when and how much to think, and `effort` is how a developer steers that decision. On the Claude API, the parameter's default for `claude-haiku-5-5` is `medium`. Thinking effort is also one of the factors in actual latency, alongside prompt length and output length.